**Troubleshooting brand audits run with Claude Opus 5.5 in Claude Cowork**

These entries cover audits in which Claude checks a folder of image exports against brand guidelines and a legal sheet and rates its confidence in each finding.

**A color finding is rated medium instead of high.**
Opus 5.5 reads images at up to 2,576 pixels on the long edge, so a printed hex value comes through clearly, as does a logo version or a line of legal text. Some color findings, however, are estimated from tone rather than read from a printed hex, and such a finding can receive only medium confidence. A gold that reads close to #D4AF37 when the guide specifies #C9A961 may be a JPG compression shift rather than the old color. Open the file and judge it yourself.

**A color that is not in the guide is listed as uncertain.**
An unlisted color is not necessarily a violation, because it may be an approved regional variant. A person should look at the item before anyone changes it.

**Near-miss colors crowd out serious legal problems.**
Tell Claude which rules are mandatory and which are tolerable, in the prompt or in the project instructions. If you state that legal copy is non-negotiable and a hex within a few points is acceptable, Opus 5.5 gives legal violations high priority and near-miss colors a lower one.

**The export was fixed, but the website still looks wrong.**
A folder audit sees files, not published pages. Claude in Chrome can open the live pages and apply the same checks to what renders there:

```
For each high-confidence violation, open the live page listed in asset-urls.csv in Chrome and tell me whether the published version has the same issue or has already been corrected.
```